**One identifier in hand, and no index to browse**

A support engineer, Aiko, was handed the identifier of a single entry from a compliance review on Claude Platform and asked to show its details in a Rust admin panel. She also sketched a "browse all" page. The entry is a compliance review item, and the Anthropic Rust SDK reads it through the beta resource `client.beta().compliance().review().items()`.

The only method there is `retrieve(ItemRetrieveParams)`. It calls `GET /v1/compliance/review/items/{item_id}`, where `{item_id}` identifies the item, and awaiting it returns a `BetaComplianceReviewItem`. That covers her detail view. The "browse all" page has nothing to call on this resource, because compliance review items have no list method, so the panel works from an identifier that she already has.

```rust
// params is an ItemRetrieveParams;
// awaiting yields BetaComplianceReviewItem
client.beta().compliance().review().items().retrieve(params).await
```